**Q: Our Claude Tag Bundle already has `plugin_01Hq3vX8kZcN2mB7pR4tY9wL`. Passing `plugin_ids=["plugin_01Mr2wP7sU3aJ8vX5cY6nS9t"]` merges the new one in, right?**

It doesn't merge. In the Claude Tag API (beta, Claude Enterprise organizations only), an update replaces the Bundle's whole plugin list, so that request would remove `plugin_01Hq3vX8kZcN2mB7pR4tY9wL` and leave only the new plugin. Name both IDs, as in this Python SDK call:

```python
client = anthropic.Anthropic()

result = client.beta.organization.claude_tag.bundles.plugins.update(
    "capp_011CZkZjLP1cWxj5EtMmdgbq",
    plugin_ids=["plugin_01Hq3vX8kZcN2mB7pR4tY9wL", "plugin_01Mr2wP7sU3aJ8vX5cY6nS9t"],
)
```

Build the list from a fresh read of the Bundle, since a plugin that someone added in claude.ai after your last read would also be dropped. The added plugin's hooks and MCP servers will run in sessions that use the Bundle.